**How to Search Consilio Data with the Aurora Connector for Claude**

Aurora, a connector in the Claude marketplace, lets a user put questions about Consilio data to Claude. The steps below follow the kinds of request that its listing describes, moving from a matter to the workspaces inside it and then to documents.

1. **Find the matter.** Ask Claude to locate a Consilio matter. Either of two identifiers works for this request: the client or the alpha-code.
2. **List the workspaces.** Once the matter is found, ask Claude to list the workspaces that it contains.
3. **Search the documents.** Ask for a full-text search across documents, giving the words or phrases of interest.
4. **Keep going in the same conversation.** The listing describes a capability that it calls AI-powered investigations, which it says let Claude follow an answer across matters, workspaces and documents within a single conversation. It also says that ambiguous queries are narrowed automatically to the right context.
5. **Check the citations.** According to the listing, each record comes with a direct source URL, which points to where that record originates.

Four tools come with the connector:

```
searchMatters
searchWorkspaces
searchDocuments
searchTickets
```

The first three names match the matters, workspaces and documents in the steps above. The fourth tool, searchTickets, is named for tickets, a kind of data that these steps do not cover.